A home baker has flour up to her wrists and a question about substituting an ingredient in her recipe. Tapping out three sentences on a phone keyboard would mean washing up first, and she would rather just say what she needs. Dictation in Claude for iOS and Claude for Android fits this moment. It lets a person speak a prompt instead of typing it, turning the spoken words into text that goes to Claude as a written message. She opens the Claude app, starts a new chat, taps the microphone icon on the right side of the chat input field, says her question aloud, and taps the arrow icon to send it. Her words show up as text in the chat, and Claude answers in writing that she can read from the counter.